Late on a Thursday, a training specialist finds he can no longer send anything to Claude. He can still sign in to the web portal and click around, and a small dot has appeared on one of the tabs. He suspects his account is broken.

This is how Claude for Government behaves when a personal limit is full. His allowance has two windows, a 5-hour one and a 7-day one. If either reaches 100%, his Claude access pauses until that window resets, even if the other window still has room. During the pause he can sign in and browse the portal, but he cannot send new messages. The dot marks the **Usage** tab for as long as a limit is full, and that tab shows when the window resets.